Polling is the way to read a Claude Managed Agents session's events in PHP with no SSE (server-sent events) stream open. The code calls the beta method `$client->beta->sessions->events->list()` with the session ID, chains `pagingEachItem()`, and iterates over the events one by one. The streaming Guzzle transporter that `streamStream()` requires plays no part here, since the call uses the default client. This loop prints each event's type and ID:

```php
foreach ($client->beta->sessions->events->list($session->id)->pagingEachItem() as $event) {
    echo "{$event->type}: {$event->id}\n";
}
```